**Capturing reporting lines from an org chart picture**

Who reports to whom is visible in an org chart image, and Claude can rewrite those relationships as data. In a Claude Cookbook example, `claude-opus-5-5` received the chart through the Anthropic Python SDK along with this instruction:

```python
{
    "type": "text",
    "text": "Turn this org chart into JSON indicating who reports to who. Only output the JSON and nothing else.",
}
```

Each vice president came back with a `name`, a `title` and a `directReports` list containing managers, all nested beneath the president. The recipe "How to transcribe documents with Claude" uses it to illustrate converting unstructured information to JSON.